**Claude Free, Pro, Max and Ultra are consumer products**

Claude Free, Pro, Max and Ultra are classed by Anthropic as consumer products. The classification also covers accounts from those plans when they use Claude Code. Separate Anthropic Privacy Center guidance addresses these products. The data deletion guidance for commercial products, which deals with Team and Enterprise plans, does not cover them.